Amara, a QA engineer, is about to test a checkout flow and wants to know what her team has already learned about it. She hesitates, because she does not want a simple lookup to alter anything her colleagues wrote down.

The `recall` tool in KoalaFix, a shared-memory connector in the Claude marketplace, answers what the team already knows. It gives a verdict first, and after that the facts, the notes and teammates' work. Asking does not edit saved facts or notes, so her colleagues' entries stay as they were. A recall does have side effects that Amara should know about. It logs what was read, it extends her own work leases, and it can flag repeated unanswered team searches.